**I'm new to this and I'd guessed the macro dashboard in the LSEG plugin for Claude is limited to one country. Is it?**

No, the Macro & Rates Dashboard workflow is described as working for any major economy. Within the LSEG plugin for Claude, it monitors four things for the economy in question: economic indicators, yield curve shapes, real rate decomposition and financial conditions. The dashboard is one of two workflows in the plugin's FX & Macro group, the other being FX Carry Trade.